**The executive summary Claude wrote for my proposal deck reads like it's all about us. How do I make it feel written for this particular client?**

Ask Claude to rebuild it around the client's problems and vocabulary. Their RFP (request for proposal) already names what they care about, so have Claude borrow that language. A follow-up prompt could be:

```
Rewrite the executive summary to lead with the three challenges from the discovery notes, then show how we address each one. Use the same terms their RFP uses for their goals, and keep it to four bullet points.
```

That request opens on the client's challenges, pairs each with your answer, mirrors their wording and caps the length. Adjust the number of challenges and bullets to suit your deal.